Sofia's insurance tool sends satellite pictures to Claude with "provide a fire risk score," and underwriters cannot tell what the scores mean. Through the Claude API, a structured prompt gives much more accurate and useful assessments. She lists five numbered steps: residence identification, tree overhang analysis, fire risk assessment, defensible space identification, and a rating from 1-4. The last step defines each level and the answer format:

```
- Rating 1 (Low Risk): No tree branches overhanging the roof, good defensible space around the home
- Rating 2 (Moderate Risk): Minimal overhang (<25% of roof), some separation between tree canopies
- Rating 3 (High Risk): Significant overhang (25-50% of roof), connected tree canopies, multiple vulnerability points
- Rating 4 (Severe Risk): Extensive overhang (>50% of roof), dense vegetation against structure
For each item above (1-5), write one sentence summarizing your findings, with your final response being the numerical rating.
```

Claude is thus guided through a systematic analysis that ends with the number.